A property-management app shows landlords a badge for each background agent job: working, needs you, retrying or ended. The developer wants the badge updated from the server without checking each job repeatedly.

Four session status webhooks in Claude Managed Agents (beta) line up with those badges:

- `session.status_run_started`: the agent started running. It fires at every transition to `running`, so one session can send it more than once.
- `session.status_idled`: the agent awaits input, for example a tool permission approval or a new user message.
- `session.status_rescheduled`: a transient error occurred and the session is retrying automatically.
- `session.status_terminated`: the session ended, either from an unrecoverable error or because it was archived.

Since termination has two causes, the app should not label every such event a failure. Events carry only `type` and `id`, so the handler fetches the session with a `GET` call for details.